**Q: TypeScript Agent SDK plus Postgres via DBHub. What do the options look like? Do I pass the connection string in `args`?**

Point DBHub at a config file instead of passing a connection string directly. In the Claude Agent SDK for TypeScript, register DBHub as an MCP (Model Context Protocol) server and allow its SQL tool:

```typescript
import { query } from "@anthropic-ai/claude-agent-sdk";

for await (const message of query({
  prompt: "How many users signed up last week? Break it down by day.",
  options: {
    mcpServers: {
      postgres: {
        command: "npx",
        args: ["-y", "@bytebase/dbhub", "--config", "dbhub.toml"]
      }
    },
    allowedTools: ["mcp__postgres__execute_sql"]
  }
})) {
  if (message.type === "result" && message.subtype === "success") {
    console.log(message.result);
  }
}
```

The `dbhub.toml` beside your script should set `readonly = true` on `execute_sql` so that writes are rejected, and `dsn = "${DATABASE_URL}"` so that the connection string comes from the environment.